React hooks belong at the top level, outside conditionals and inside a functional component, and those three conditions are what an autonomous coding agent verifies on seeing "Invalid hook call". A `setState` call during render, the dependencies of `useEffect`, and state updates made unconditionally are the suspects behind "Too many re-renders". Both checklists sit under "React Errors" in Step 5, Common Issues and Solutions, of `prompts/DEBUGGING_GUIDE.md` in the archived repository anthropics/riv2025-long-horizon-coding-agent-demo.